**Argument order in `client.beta.memory_stores.memories` (Python)**

The methods on `client.beta.memory_stores.memories` manage entries in a Claude Managed Agents memory store (beta), and they differ in what comes first. `create()` starts with the memory store ID. `retrieve()`, `update()` and `delete()` start with the memory ID and receive the store through the `memory_store_id` keyword. With `store` as an existing memory store:

```python
mem = client.beta.memory_stores.memories.create(
    store.id,
    path="/preferences/formatting.md",
    content="Always use tabs, not spaces.",
)
client.beta.memory_stores.memories.delete(
    mem.id,
    memory_store_id=store.id,
)
```